**`advisor` as the only enabled member of `multiagent_20261001`**

The `advisor` member of a Claude Managed Agents (beta) `multiagent` block names a model that the agent consults mid-turn. When an advisor was the sole entry in an old `coordinator` block's `agents` list, the migrated block enables `advisor` and disables both `subagents` and `workflows`, since such an agent does its own work. Send the whole block through one `agents.update()`. In Python, with `advisor_model` holding the advisor's model:

```python
multiagent = {
    "type": "multiagent_20261001",
    "advisor": {"type": "enabled", "model": advisor_model},
    "subagents": {"type": "disabled"},
    "workflows": {"type": "disabled"},
}
```